The `tools` array of a Claude Messages API request holds tool definitions. A definition gives a `name`, a `description` of what the tool does, and an `input_schema`, written in JSON Schema, for the tool's input. The `get_weather` tool below takes an object with one required string property, `city`.

```json
{
  "name": "get_weather",
  "description": "Get the weather forecast for a city.",
  "input_schema": {
    "type": "object",
    "properties": { "city": { "type": "string" } },
    "required": ["city"]
  }
}
```